Mocked responses and traced requests share a weakness after an upgrade from `anthropic` Python SDK 0.x to 1.x. Both kinds of tooling may work by patching `httpx`, while 1.x sends its Claude API requests through `httpx2`, so the tooling quietly loses sight of them. Test code is exposed if it uses `vcr`, `respx`, `MockTransport` or `pytest_httpx` (recognizable by `httpx_mock`). Monitoring is exposed if it uses Sentry's `HttpxIntegration` or the `HTTPXClientInstrumentor` in `opentelemetry.instrumentation.httpx`.